**Which refresh errors should monitoring expect during operator maintenance?**

*I'm writing alert rules before we touch our operator service account. What codes will token refreshes return?*

In Linked billing (beta), the operator service account is the account your back end uses to bill linked customers. After you change or archive it, `auth.claude.com` answers refreshes like this:

| Token state | Operator changed | Operator archived |
| --- | --- | --- |
| Working | `unauthorized_client` | `unauthorized_client` |
| Already revoked or expired | `invalid_grant` | Either error |

Every refresh of a working token is refused in both cases. After an archive, `unauthorized_client` doesn't prove that the token was still good, because a revoked or expired one can return it too.